Human approval steps and audit controls accompany Claude across three client offerings from one company. The offerings are FinX for banking, IntelliOps for telecom, and CarePath for healthcare, and in every one of those industries Claude is deployed together with those two safeguards. The company following this practice is the digital transformation firm UST, as its customer story on claude.com reports.